"Evals before every publish" is a maintenance habit for shared Claude Cowork plugins, the bundles of skills that a team distributes. It means treating the eval loop, in which you check the plugin against the cases you care about, as the gate for release. If those cases don't hold up after a change, the change should not be pushed to everyone.